Cloud administrator Sakura is writing the IAM policy for a role in a brand-new AWS account. The role will let her media company's shared Claude Code server call models on Amazon Bedrock, and her first draft grants one action on the inference profiles alone.

That draft falls short for a Claude apps gateway, the self-hosted service that forwards Claude Code requests to a model provider. Its Amazon Bedrock upstream needs an AWS principal with two actions:

- `bedrock:InvokeModel`
- `bedrock:InvokeModelWithResponseStream`

Both must be granted on two sets of resources: the `inference-profile/us.anthropic.*` ARNs and the underlying `foundation-model/anthropic.*` ARNs.

Permissions aren't the whole job. Anthropic's one-time use case form must also be submitted for the account, from the Model catalog in the Bedrock console. Because the account is new, Sakura submits that form as well.